**Where `read_only` enforcement stops inside the sandbox**

The `read_only` access mode for memory stores is enforced inside a Claude Managed Agents self-hosted sandbox (beta) by two tools: `write` and `edit`. Each refuses to change a file in the store's directory. Nothing local stands in the way of a shell command. A `bash` call can rewrite a memory file, and so can a custom tool or an MCP server that you serve from the sandbox. The store itself stays safe, since the worker that handles syncing uploads nothing from a read-only directory.